**Our platform team writes Go, another team writes Java, and one legacy service is PHP. What do we each call to manage identity providers and rules for Claude's federated auth?**

You want the federation issuers and federation rules accessors of the Claude Admin API, part of Workload Identity Federation (WIF). An issuer registers an OIDC identity provider, and a rule binds an issuer to a service account.

| SDK | Issuers | Rules |
| --- | --- | --- |
| Go, C# | `client.Organization.Federation.Issuers` | `client.Organization.Federation.Rules` |
| Java, Rust | `client.organization().federation().issuers()` | `client.organization().federation().rules()` |
| PHP | `$client->organization->federation->issuers` | `$client->organization->federation->rules` |

Go shares its capitalized form with C#, and Java shares its chained-method form with Rust. All three teams need an OAuth access token with the `org:admin` scope, because these endpoints refuse Admin API keys.